**Federation environment variables in an EKS Pod spec**

`ANTHROPIC_IDENTITY_TOKEN_FILE`, `ANTHROPIC_FEDERATION_RULE_ID`, `ANTHROPIC_ORGANIZATION_ID`, `ANTHROPIC_SERVICE_ACCOUNT_ID` and `ANTHROPIC_WORKSPACE_ID` are the Workload Identity Federation variables that the Anthropic SDK reads automatically. The first holds the path of the projected service-account token, and the rest hold IDs. When an EKS Pod spec sets them, the Claude API client can be created without arguments, as in Python:

```python
import anthropic

client = anthropic.Anthropic()
```